All commands in the code-modernization plugin are written never to edit the legacy code under `legacy/$system`, yet that remains a convention until something enforces it. To see whether anything does, the plugin inspects the project's `.claude/settings.json` and `.claude/settings.local.json` and the user's `~/.claude/settings.json` or `settings.json` in `CLAUDE_CONFIG_DIR`, without changing them or proposing looser permissions. A rule in managed (organization) settings stays invisible, as those are not read. This inspection is Check 7 of the modernize-preflight command.